**Three teams, three hosting choices for Claude Managed Agents**

Two parts of Claude Managed Agents can move onto a customer's infrastructure. The *sandboxes* are the isolated workspaces, such as containers or VMs, where an agent's tools run commands and handle files. The *service* is the API, the agent loop, and the storage that holds agents, sessions, and session history. These cases show how a requirement maps to an option.

**Team one has no hosting requirement.** It stays on cloud sandboxes, the default. Anthropic runs the sandboxes, the service, and the model.

**Team two wants the agent's build commands to execute on its own machines.** Tool execution is the only thing it needs to move, so self-hosted sandboxes fit. The team hosts the sandboxes, while the service and the model remain with Anthropic.

**Team three sends all model traffic through a gateway it operates.** This calls for self-hosted Claude Managed Agents, in which the team hosts the service as well as the sandboxes, and the model runs at Anthropic or at a provider that the team picks. The team can use a cloud account or an on-premise data center, and it has to request access from its Anthropic account team.

Either of two needs points to team three's option:

- Model calls must go to Amazon Bedrock, Claude Models on Google Cloud (Google managed), Microsoft Foundry, or your own model gateway.
- Agents, sessions, and session history must be stored on your own infrastructure.

If team two later had to keep session history in its own database, self-hosted sandboxes would no longer be enough, because that storage belongs to the service, which Anthropic hosts under that option.